**One block shape for good and bad tool outcomes in the Claude API**

Reporting a failed tool call to Claude takes the same structure as reporting a successful one. The application still sets `"type": "tool_result"`. It still copies the `id` of Claude's `tool_use` block (the request to run the tool) into `tool_use_id`, so that the outcome matches the call. It still fills `content`, this time with the error text where the tool's output would have gone. A single extra field separates the failure from a success, and that field is `is_error`. A Python example, where `tool_use` is the requesting block:

```python
{
    "type": "tool_result",
    "tool_use_id": tool_use.id,
    "content": "Too many attendees (max 10)",
    "is_error": True,
}
```